**We set `disableSshSavedPasswords` to `true` after some Windows users had already saved SSH passwords in Claude Desktop. Those are wiped now, correct?**

They aren't. With the setting on, two things change for SSH remote sessions: the sign-in dialog no longer has the **Remember password for `<host>`** checkbox, and Claude Desktop doesn't use saved passwords when it connects to a host. The setting doesn't delete those passwords.

To remove one, have the user hover over the connection in the environment picker, click its gear icon, click **Edit connection…** if it appears, and click **Forget** next to **Password saved**. For devices that haven't started using the OpenSSH client yet, put the setting in Claude Code managed settings first.